**Q: I've built a React single-page app with Vite and need it running on Domino. I've heard Claude's Domino Data Lab plugin knows about the reverse proxy side of this. True?**

Yes. In the Domino Data Lab plugin from the Claude marketplace, the domino-apps component covers deploying web applications to Domino Data Lab, and its stated expertise is React apps built with Vite that sit behind Domino's reverse proxy. Its topics include configuring `app.sh`, port configuration, base path handling for SPAs (single-page applications), and CI/CD. A Vite and React SPA being deployed behind Domino's proxy is the case that domino-apps is described as specializing in.